**I numbered my hillclimb reps 1, 2, 3. Is that the convention?**

The numbering starts at 0. In the hillclimb state schema (v2), a `RepResult` is one run of a case under one variant, and its optional `rep` field is a 0-based index. When `rep` is omitted it defaults to the entry's position in the array, so three runs written in order need no explicit numbers.

Each entry holds `scores`, typed `{ [metric_id]: number }`, whose keys are the ids of the metrics declared in the state:

```json
"results": {
  "v1": [
    { "scores": { "pass": 1, "clarity": 7 } },
    { "scores": { "pass": 0, "clarity": 5 } },
    { "scores": { "pass": 1, "clarity": 8 } }
  ]
}
```

These entries are reps 0, 1 and 2.